**Q: I maintain a repo whose Claude Approvals rule is strict and marked `nested: inherit`, so I figured nothing could switch it off. Can our organization policy still get around it?**

It can, with `nested: bypass`. The organization policy in the config repository is the parent of your repository's root `.claude/approvals.yml`. When one of its rules is marked `bypass`, has a `verdict`, and applies to a file, it bypasses your repository's rules for that file. That includes rules stricter than the organization's and rules marked `inherit`.

A `bypass` rule also bypasses the organization's own `overwrite` rules. Both conditions have to hold for it to take effect: the organization's rule needs a `verdict`, and it has to apply to the file in question.